Workers are sometimes cut off before finishing, and what they leave behind must not be mistaken for a result. In `/math-proof:siege`, from the math-proof Claude Code plugin, such leftover notes are unverified, count only as leads, and sit in a `DIR/…_q{k}.partial.md` file, with the query listed as "partial" in `DIR/index.md`. Finished answer files, by contrast, end with an "=== END OF ANSWER … ===" line, which both the DRAFT BRIEF and the REFINE BRIEF describe to the judge as bookkeeping, not mathematics.